**Our team runs Claude Code through Amazon Bedrock. I've been telling people that typing ultrathink in the terminal gets them xhigh effort for a turn. Is that right for us?**

Not on Amazon Bedrock, which is a provider where ultrathink can't raise effort. The keyword raises a turn to xhigh effort through the Claude API, on Claude Opus 5.5, Claude Sonnet 5.5, Claude Haiku 5.5 and Claude Fable 5.1, with Claude Code 2.1.311 or later. On Bedrock, or any other provider where the keyword can't do this, your team should set the effort level instead.